**The one-time `renew-cert` test**

A `renew-cert` test run comes before the renewal schedule on a Docker Compose install of a Claude Enterprise MCP tunnel. Replace `/path/to/mcp-tunnel` with the real deployment directory and run the command once:

```bash
cd /path/to/mcp-tunnel && docker compose run --rm -T setup renew-cert --output=dir:/data --renew-before=720h
```

On a new install, the log shows `server certificate not yet due for renewal; skipping`. Installs that use your own server certificate have no renewal job to test, because they run no setup component.